**Q: When does a claim get `sponsor_only` set to true?**

In the Clinical Trial Forecast skill from Anthropic's `anthropics/life-sciences` repository, `sponsor_only` is a flag on a claim extracted from the forecast report. The claim-extraction prompt tells Claude to set it to true in two cases. The first is when the claim's substance rests only on the person's request in `question.md` or the background they supplied in `intake/`. The second is when the claim is purely the forecast's own judgement with nothing public to check. The skill's checkers work from public sources and never see the report.